**Q: After my MCP server asks for input, is the client guaranteed to come back? And if the answer isn't good enough, do I get only the one shot at asking?**

No on both counts. In the Multi Round-Trip Requests (MRTR) pattern of the MCP 2026-07-28 specification, the server asks by returning an `InputRequiredResult`, which terminates the initial request. Servers MUST NOT assume that clients will fulfill the `inputRequests` (the map of requests for input) or retry the original request, so write your server to cope with a retry that never arrives.

If the client does retry, you can ask again. A server MAY return an `InputRequiredResult` on multiple attempts at the same request, repeatedly prompting the user until it has what it needs to complete the request.